Every night, a job at a supermarket cooperative is meant to copy the record of activity in Claude Enterprise into a data warehouse. It needs events, with no access to anyone's chats, and it should span headquarters and each regional organization.

The Activity Feed of Claude's Compliance API, served at `GET /v1/compliance/activities`, holds that record. On a Compliance Access Key, the permission (called a scope) that grants reading the feed is `read:compliance_activities`. An audit pipeline that only reads the Activity Feed needs this scope and no other, so the developer leaves the rest unselected when the key is created.

Breadth depends on the key's coverage. A key covering the parent organization reads events for the parent and all its linked organizations, the workload organizations beneath it. That kind is created at admin.claude.com. A key created in claude.ai covers one organization.